Fallback credit needs no action from a developer who uses server-side fallback, because the Claude API applies it automatically. The evidence is on the fallback attempt's entry in `usage.iterations`, where the credit appears as cache reads in place of cache writes. Two limits apply: the amount can be zero, and a turn served by sticky routing (which skips the first model on later turns) receives no credit. Server-side fallback is a beta feature that retries refused requests on another model.